**We just switched on SSH remote sessions in Claude Desktop. Is that all there is to configure, or can I manage them further?**

There is more you can manage. SSH remote sessions let a user's Code session work on a remote host over SSH, and once they are on, an administrator has three kinds of control. You can give users ready-made SSH connections with the `sshConfigs` key, so that named hosts show up in the environment picker. You can control where Code sessions run, for example by setting `disableDesktopLocalSessions` to `true` to turn off sessions on the device itself. And you can limit which files users download from a host. All three build on SSH remote sessions already being on; adding `sshConfigs` does not turn them on.